Ten or more files to explore, or three or more independent pieces of work: either condition marks a Claude Code task as a good candidate for delegation. Anthropic calls it "a strong signal" that the user should steer Claude toward separate Claude instances, each working in its own context window and reporting back only relevant results. Those instances are Claude Code subagents.